**Self-hosted sandboxes in Claude Managed Agents (TypeScript SDK)**

Self-hosted sandboxes for Claude Managed Agents became supported in the Anthropic TypeScript SDK client in version 0.97.0 on 2026-05-19, and that release included sandbox helpers. Three months afterward, version 0.120.0 (2026-08-19) added self-hosted sandbox memory. The other feature in 0.120.0 was web search config for Managed Agents.